A complete proof is not discarded in `/math-proof:siege` (math-proof plugin) merely because the worker that wrote it was interrupted. When unfinished notes contain a full written proof or refutation of the ledger's `[GOAL]` claim, or of a previous goal that was later raised and that the audit rule still covers, the judge treats it as "in hand". It records the settled `[GOAL]` line, citing the query's stem (for example `round3_q2`) as locator, and leaves the verdict to the verify queries that check the text. The plan brief calls this its one exception for `.partial.md` files.